**What happens after `/add-dir` succeeds**

`/add-dir <path>` is the Claude Code command that adds a working directory for file access. Once an add succeeds, Claude Code runs the `DirectoryAdded` hooks that you have configured. The command is also usable in the middle of a response. If you run it while Claude is responding, Claude's next tool call can access the directory as soon as you have confirmed the add.